**Client ID Metadata Documents (CIMD)**

Client ID Metadata Documents (CIMD) are the recommended way for an identity provider, the service that manages your users' accounts, to recognize apps like Claude. If you plan an MCP server that uses OAuth sign-in, check your identity provider against the requirements in Claude's authentication guide before you start building; ideally it supports CIMD. Dynamic Client Registration is an older way of doing the same job. It still works with Claude, but the MCP specification has deprecated it.